# Review comments: "Load team wiki rules into the opening message"

The pull request targets a Claude API agent and builds each new conversation like this (outline):

```
system: product instructions + house-rules file (only our team can change it)
user:   team wiki rules (any workspace member can edit) + the user's task
```

**On the house-rules file.** Trust is not a problem here. An instruction file under our sole control is allowed in a system message.

**On the wiki rules: blocking.** Other people can edit this page, and the user would not expect Claude to trust it. Text of that kind, like a shared `AGENTS.md` or stored memory, reaches Claude only inside a `tool_result` block, and the first version is no exception. Pasting it into user-message text is not allowed. Neither is `system` in a new conversation, nor a system message, which Claude follows as our own instruction. A file the user does expect Claude to follow could sit in a user message, but this page is not one.

**Suggested change.** Either tell Claude to read the page with a tool, leaving its text out of the prompt, or append the call ourselves after the user message:

```
user:      the user's task
assistant: tool_use block for the declared file-reading tool, id A
user:      tool_result block, tool_use_id A, holding the wiki text
```

The two appended messages are adjacent and permanent. When the page changes, add another pair under a fresh `id`.

**Why fix it before merge.** Replayed `thinking` blocks are checked against the conversation before them, so removing the text from a live opening message or `system` later invalidates all earlier thinking. The Claude API was seen returning a 400 for this on 2026-12-16 with `prefix_mismatch_behavior` at `"error"`.